**Questions and answers: using the Harvest plugin in Claude**

*Which Harvest records can I review from Claude?*
The Harvest plugin for Claude covers time entries, projects, tasks and invoices. In each case, it lets you review the ones that your Harvest account already has access to.

*Can I track time, or only look at it?*
You can do both. The plugin lets you start and stop a timer, and it lets you log time or correct it. You can also check a time report.

*What does it offer for budgets and billing?*
You can check a project's budget. For billing, you can list invoices or draft them from tracked work.

*How should I phrase a request?*
The plugin's marketplace listing gives three examples in ordinary language, with sample project names. To begin timing work, it shows "start a timer for the Acme redesign". To look back, it shows "what did I work on this week". To bill, it shows "invoice the tracked time on the rebrand project".

*Are there tools for clients, users and the account?*
Yes. Two listed tools concern clients, namely `create_client` and `list_clients`. The list also includes `list_users` for users and `get_account_settings` for the account's settings.